Suppose an application runs under a service account and is about to send its first message to Claude through a Google Cloud project. That service account must hold `roles/claude.user` on the project and have Application Default Credentials. The project needs an active subscription along with a fully set up Anthropic organization, and the application must know both the project ID and the workspace ID. A developer working locally also installs the gcloud CLI. Together these are the requirements for calling Claude Models on Google Cloud (Anthropic managed).